Right after a computer wakes behind a VPN, a scheduled task in Cowork may be unable to reach the model at all. Starting with the 2026-09-04 release of Claude Desktop, a task that failed in this way got further attempts, timed at 5, 15, and 30 minutes. The condition was a complete failure to reach the model. These attempts were the automatic re-runs introduced in v1.46388.1.